An upload labeled `application/octet-stream` tells an Inference hooks AI security server that neither the file's bytes nor the caller's claimed type yielded a type; that value appears in `media_type`. A null size means Anthropic didn't know it when sending, and a number may be the caller's own report; that field is `size_bytes`. A name may be the caller's, one the upload route set instead, or a cut version that usually keeps the extension, so rules shouldn't depend on the characters before it; that's `file_name`. File frames carry these fields (beta file checks, Claude Enterprise only).